One-call-per-turn behavior in Claude Fable 5.1 agent loops is an efficiency problem, and answer quality is unaffected by it. The term describes the model issuing independent tool calls in separate turns when it could have batched them into one response. Every additional turn has three costs: tokens, a round trip to the Claude API, and wall-clock time. It might occur in coding and computer-use loops where the task implies the next calls without requesting them.